Striking a word, inserting a phrase or restructuring a subclause tells a counterparty "we have specific asks," and such edits are quicker to read, understand and accept. Swapping out a whole clause instead says "we threw out your drafting": it is aggressive, forces a full re-read and discards language that was acceptable. Because a redline serves negotiation rather than rewriting, Claude is directed to make the smallest possible edits to vendor contracts by the `/vendor-ai-review` skill of the ai-governance-legal plugin in anthropics/claude-for-legal.